The RBAC Groups API is the part of the Claude API that deals with an organization's RBAC (role-based access control) groups. Its availability is restricted to Claude Enterprise organizations only. One of its endpoints is Get RBAC Group, a beta organization endpoint called with `GET /v1/organizations/rbac_groups/{rbac_group_id}`, and the Claude Enterprise requirement covers that call along with the rest of the RBAC Groups API.